**`with client.messages.stream(...)` wrapped for `ValueError`**

`client.messages.stream(...)` in the Python Claude SDK raises `ValueError` from its iterator when a tool with `eager_input_streaming` produces JSON that cannot be parsed at all. The `try` encloses the entire `with` block:

```python
try:
    with client.messages.stream(...) as stream:
        message = stream.get_final_message()
except ValueError:
    ...  # re-issue the request, with a retry cap
```

The `tool_use` block did not complete, which leaves no `tool_use_id` to reply to, so recovery means sending the request again.